Pricing for the text editor tool, the Anthropic-defined tool through which Claude views and modifies text files, follows the structure used for other Claude tools. A Messages API request that includes it is billed at the standard input and output token prices of the Claude model in use. On top of those base tokens, the tool requires a fixed number of additional input tokens. For `text_editor_20250728`, the number is 974 on Claude 4.7 and later models and Claude Mythos Preview, and 745 on Claude 4.6 and earlier models.